Before approving a move off Amazon Bedrock, the technical director of a surf-forecast service writes down two questions. Can the team use Claude from the AWS region where its servers already run? Can it bring along the Anthropic account that it opened for experiments last year?

On location, Claude Platform on AWS is available in all AWS commercial regions. Amazon Bedrock availability follows the Amazon Bedrock regions list. The region appears in the base URL, `aws-external-anthropic.{region}.api.aws`.

On the account, the answer is no. Bedrock, whether `bedrock-mantle` or `bedrock-runtime`, requires no Anthropic organization at all. Claude Platform on AWS is operated by Anthropic and creates a new Anthropic organization at sign-up. An organization that already exists cannot be converted, so the surf-forecast team plans for a fresh organization instead of an upgrade of last year's.